A bioinformatician maintains a handy utility that many labs use and few strictly need, and he wonders whether a convenience can count as high-impact work. The Optimization Function Selection skill in Anthropic's bio-research plugin uses BLAST, the sequence comparison tool, as a technology development example. Technology is scored on two axes: how widely it is used and how critical it is. The skill rates BLAST VERY HIGH on wide use, since virtually all molecular biologists use it, and LOW-MEDIUM on criticality, calling it helpful but rarely essential. Its conclusion is that extreme breadth of use gives enormous cumulative impact. The suggested framing is "Enables rapid sequence comparison across all biological databases." Following that pattern, the bioinformatician would present his utility as technology and argue from breadth of use, because the skill says scoring well on one axis suffices.